**An inherited plugin with no version file**

Rosa took over IT at a small museum and found a collections plugin in `/etc/claude-desktop/org-plugins/`, the system-wide folder from which Claude Desktop on 3P loads organization plugins on Linux (version 18.35363.0 or later). She needs to push an update, but the plugin's folder lacks `version.json`, the file whose `version` string triggers updates. How has Claude Desktop been tracking it?

When a plugin in `org-plugins/` has no `version.json`, Claude Desktop uses the modification time of the plugin's folder in place of a version string. That timestamp is what stands in for a version in the museum's setup.

If Rosa prefers an explicit number, she can add `version.json` to the plugin's folder:

```json
{"version": "1.2.3"}
```

From then on, she rolls out a release by updating the plugin's files and changing that string, and curators get the change at their next launch of Claude Desktop.